**Troubleshooting: parallel tool calls appear in a different order than Claude's code listed them**

*Applies to:* Programmatic Tool Calling (PTC) on the Claude API, where Claude's code calls tools from a code execution container. The case below comes from the Python PTC agent in the Claude Cookbook of November 24, 2025, run with `claude-sonnet-4-6`.

*Symptom:* Claude's script defined `exceeded_ids = ['ENG001', 'ENG003', 'ENG007']` and launched one `get_custom_budget` call per ID in parallel. The Tool Use blocks in the response were ordered ENG003, ENG001, ENG007.

*Explanation:* Tool calls that code launches in parallel do not necessarily show up in the sequence in which the code created them.

*What to check:*

1. Read each block instead of relying on its position. Every call from Claude's code is its own Tool Use block with a `toolu_` ID, the tool name and the JSON input, and the cookbook's visualizer marks its caller as "code execution environment". The block `toolu_01E5bqQ4xKX7FTdhh6xLkw4E` came second of the three, and its input `{"user_id": "ENG001"}` tells you which employee it concerns.
2. Count the log lines. The agent prints one line per Tool Use block that originated in code, so three calls give three lines. They name the tool but not the input, so they cannot reveal the order.
3. Note the container. The agent also logs the ID (prefix `container_`) and the expiration timestamp of the container that runs the code.

The log for this response read:

```
[Container] ID: container_011CVSAwq5J4vNPi3A4P2Rwh
[Container] Expires at: 2025-11-24 05:41:33.430636+00:00
[PTC] Tool called from code execution environment: get_custom_budget
[PTC] Tool called from code execution environment: get_custom_budget
[PTC] Tool called from code execution environment: get_custom_budget
```